The `/analyze` skill in Anthropic's Data Analyst plugin offers tips to the people who use it. It advises being specific about time ranges, segments or metrics when possible. Users who know the relevant table names should mention them, because doing so speeds up the process. The skill also notes that Claude may break a complex question into multiple queries.